# Troubleshooting: a Claude Code plugin hook doesn't seem to run

A hook is an action that Claude Code runs automatically on an event, and a plugin keeps its hooks in `hooks/hooks.json`. When one appears to do nothing, work through these causes in order.

**It ran without output.** A successful `PostToolUse` hook is silent: with exit code 0, nothing reaches the transcript. An empty transcript therefore proves nothing. Turn to debug logging, or inspect whatever the script is meant to modify.

**The matcher names the MCP server and not the tool.** Tools from an MCP server that the plugin itself declares follow the pattern `mcp__plugin_<plugin>_<server>__<tool>`. For a `query` tool on the `db` server in `my-plugin`, this matcher never fires:

```json
"matcher": "db"
```

The full tool name does:

```json
"matcher": "mcp__plugin_my-plugin_db__query"
```

**Another enabled plugin has the same name.** In that case Claude Code registers the `hooks/hooks.json` hooks of just one of the two plugins and leaves out those of the other. Open `/plugin` and look for the note that reports this.

**The session hasn't loaded the change.** Hooks are registered at the moment a session loads the plugin. After adding one, run `/reload-plugins` or begin a new session.

One suspicion can be ruled out. A plugin's hooks aren't waiting for you to run one of its skills or commands. Once registered, they respond to their events, and the `matcher` is what limits when they run.